**Q: Where does Step 3 of Anthropic's clinical-trial-protocol skill put what it writes?**

Step 3, titled Clinical Protocol Intervention Details, tells Claude to create a new file:

```
waypoints/03_protocol_intervention.md
```

The file contains only protocol Sections 6-7 and runs to about 1,200 lines. Section 6 covers the study intervention, and Section 7 covers study intervention discontinuation and participant discontinuation/withdrawal. The clinical-trial-protocol skill, which is in Anthropic's anthropics/healthcare GitHub repository, gives a four-part procedure: generate Section 6 content, generate Section 7 content, write both to the new file, and confirm that the file was created successfully. The instructions flag as important that this is a new file holding those two sections alone.